Rolling truncation, a pinned document rewritten every turn, tail-kept compaction and background compaction lack any append-only client-side form on the Claude API unless the `compact-2026-09-04` beta is used, and the beta makes the two compaction shapes append-only. On preserved-thinking models such as Claude Opus 5.5, these patterns invalidate later `thinking` blocks again and again. Measure the drops, then decide between sending `drop_block` from the swap onward and stripping the thinking from the kept turns.